**At what point in a conversation does `disable_parallel_tool_use` need to be set?**

*I'd planned to switch it on only once I see several tool calls come back.*

That would be too late for those calls. On the Claude API, `disable_parallel_tool_use` has to be set on the request that returns `tool_use`, which is the request where Claude produces the tool calls. Setting it on a later request, such as the one that carries your `tool_result` blocks, has no effect on tool calls that were already made.

This timing is the likely explanation whenever the setting seems ignored. If you want it to govern the first tool calls in a conversation, include it on the request that generates them.